To reach shared code in a plugin's `lib/` folder from an agent file, a Claude Code plugin can begin the path with `${CLAUDE_PLUGIN_ROOT}`, which gives portable path references. An example that fetches monitoring metrics does it this way:

```javascript
const { DatadogClient } = require('${CLAUDE_PLUGIN_ROOT}/lib/integrations/datadog')
const metrics = await DatadogClient.getMetrics(service, timeRange)
```

The required module corresponds to `lib/integrations/datadog.js`. This snippet appears under Monitoring Integration in the deployment-orchestrator agent of `enterprise-devops`, the advanced sample in Anthropic's plugin-structure skill.